# The Four Altitude Levels Compared

Anthropic's bio-research plugin includes a Decision Tree Navigation skill that sorts a researcher's activity into four altitude levels and recommends how often to visit each one.

| Level | Name | Focus | Frequency | Scheduled activity |
|---|---|---|---|---|
| 1 | Ground Level | Doing the work, troubleshooting, optimizing | Daily | Experiments, coding, analysis |
| 2 | Strategic Altitude | What did we learn? What should we do next? | Weekly | 1-2 hours of evaluation, ideally Friday afternoon |
| 3 | Field Altitude | How does this fit in the broader landscape? | Monthly | Reading new papers, attending seminars |
| 4 | Career Altitude | Is this the right use of my finite time? | Quarterly | Check-in with a mentor |

The contrast between the first two rows carries the skill's core principle, "Learn the altitude dance". At Level 1 the researcher is fully immersed in code or experimental details. At Level 2 the same person steps back with a clear head and judges the results as though somebody else had produced them. The skill says these cannot happen at the same time, which is why it calls for frequent and deliberate alternation.

Level 2 comes with a weekly protocol of six steps. It opens with clearing your head through a walk, a coffee or a change of scene, followed by a review of what happened during the week. Two questions come next: what was learned, and what should happen next. The researcher then updates the decision tree and finishes by planning the Level 1 work for the following week.